`/usage-credits` runs from mobile and web in a Claude Code Remote Control session, with one exception for Team and Enterprise members who lack billing access. For them, the command typed from the Claude app or claude.ai/code doesn't send a usage-credits request to the admin. Sending needs a confirmation that appears only in the interactive CLI, so the command tells the member to run it there.